# Worked example: adding a trigger eval to a Claude Code plugin in a subdirectory

Priya maintains a repository that keeps a Claude Code plugin in `plugins/my-plugin`. She wants to know how often Claude invokes the plugin's skill when people ask in their own words.

**First problem: the skill is missing.** The plugin shows under **Installed** in `/plugin` with no errors, yet typing `/` doesn't offer the skill. She had put `skills/` inside `.claude-plugin/`, where it isn't scanned; that directory should hold only `plugin.json`. Claude Code loads skills from `skills/` and commands from `commands/` at the plugin root. She moves the folder up a level and runs `/reload-plugins`, and the details pane in `/plugin` now lists the skill.

**Second problem: the eval scaffold stops.** From the repository root she runs `claude plugin eval init` and gets `<directory> is not a plugin or skill folder`. The `init` command writes its suite under the working directory, and an `evals/` directory at the repository root is one the plugin would never see, so the command stops. She changes to the directory that holds `.claude-plugin/plugin.json` and repeats it:

```shell
cd plugins/my-plugin
claude plugin eval init
```

The directory holding a skill's `SKILL.md` also qualifies. Had she wanted the suite in another location on purpose, she would have passed `--eval-dir`.

**Measuring.** She writes an eval case with a `tool_used: Skill` grader and runs `claude plugin eval`, which measures triggering across realistic prompts. She reruns it whenever she edits the description.

**One caution.** Her users may have many skills installed. In that case Claude Code shortens descriptions to fit the skill listing's character budget, which can remove the keywords that Claude needs for a match.